**The `examples/` directory of the plugin-settings skill**

`examples/`, inside the plugin-settings skill of the plugin-dev toolkit (anthropics/claude-plugins-official), holds three working examples for the `.claude/plugin-name.local.md` settings pattern used by Claude Code plugins. `read-settings-hook.sh` is a hook that reads and uses settings. `create-settings-command.md` is a command that creates a settings file. `example-settings.md` is a template settings file.